# Briefing: what a sandbox holds and reaches in the OpenShell demo

**Subject.** The NVIDIA OpenShell demo in the anthropics/claude-quickstarts repository, which gives each Claude Managed Agents session its own sandbox on self-hosted hardware.

**The starting boundary.** Managed Agents keeps the agent loop on Anthropic's servers and executes tool calls in a sandbox apart from it. With a self-hosted environment, running that sandbox becomes your job. The demo uses OpenShell and a `policy.yaml` file to add one more layer of control to it.

**Network reach.** A sandbox can contact exactly one host, `api.anthropic.com`, and only six routes there.

| Routes | Scope |
|---|---|
| Four | The sandbox's own session |
| Two | Work items in its own environment |

A work item is the queue entry that a session receives each time it has something to run. Every other host is unreachable from the sandbox.

**File writes.** Only two directory trees accept writes: `/workspace` and `/tmp`.

**Credentials.** The environment key, which you mint in the Console for the self-hosted environment and set in the host's `.env` file as `ANTHROPIC_ENVIRONMENT_KEY`, never enters a sandbox. Instead, each worker (the `ant beta:worker run` process inside the sandbox) is handed the token for its own session, piped over stdin.

**Limit of coverage.** These restrictions apply to the sandbox and nothing beyond it. Tools that run on Anthropic's side, namely `web_fetch`, `web_search`, and MCP servers, do not pass through the policy.